Sam tests a web shop and likes having Claude Code work with the browser after a fix. Since turning on the experimental option that scripts tool calls, he finds the browser integration is missing from the session, and a connector won't send a file he wanted to pass along.

Both symptoms are limits of Code Mode, in which Claude writes JavaScript that makes several tool calls in one step. While Code Mode is on, these Claude Code features can't be used:

* Remote Control
* Claude in Chrome
* computer use
* MCP events

Connectors also can't use file transfers to send files. Because Code Mode is off by default, Sam gets the ordinary tools back by starting `claude` without `CLAUDE_CODE_EXPERIMENTAL_CODE_MODE` set to `1`. It has to be a new session, since a Code Mode session resumes only with Code Mode on.